Priya has just taken over the developer tooling team at a logistics company on Claude Enterprise. Before changing anything, she wants to know whether all engineers get one shared set of Claude Code settings or whether different groups get different ones, and in what order those groups count. So far she has been asking colleagues and getting conflicting answers.

The Claude API answers this with the Get Claude Code Managed Settings Configuration endpoint:

```
GET /v1/organizations/claude_code/managed_settings/configuration
```

It retrieves two things: the organization's managed settings mode (how settings are served to members) and its RBAC Group order (the precedence of role-based access control groups that have settings). The endpoint belongs to the Claude Code Managed Settings API, which is in beta and open to Claude Enterprise organizations only. Priya calls it with an organization-level Admin API key holding the `read:claude_code_managed_settings` scope and the header `anthropic-beta: ce-claude-code-managed-settings-2026-10-06`.